Checking HIPAA eligibility across Claude Managed Agents gives one answer for every sub-feature: not eligible. Leaving out or adding a particular sub-feature does not change that status. It therefore also covers the beta feature that registers per-user credentials for third-party services and attaches them to sessions, known as vaults.